**A readiness check before the pilot**

Hannah, a department coordinator at a publishing house, has been asked to let editors log in to Claude from Word next week. The company's connection runs through a custom Bedrock base URL, and two of the pilot editors were never added to the Claude organization.

Turning on sign-in for Claude for Microsoft 365 (the add-in for Excel, PowerPoint, Word, and Outlook) from the Enterprise Admin Console has prerequisites that she should confirm first:

- The admin doing it is an Owner or Primary Owner of the organization.
- The users are members of the organization.
- The provider meets the add-in's requirements.
- The Connection page under Desktop 3P is saved.

Her two editors need to become members. The connection is the larger obstacle, because custom Bedrock base URLs aren't supported, and neither is Bedrock Mantle.